**Which customer-side protections drop away under Linked billing?** *Documenting the feature for our team and I want the exact list.*

Four settings in the customer's Claude organization don't apply to requests that your app bills to it: zero data retention (ZDR), the business associate agreement (BAA), customer-managed encryption keys (CMEK), and the IP allowlist. Linked billing, a beta feature of Claude Platform OAuth that lets customers pay for Claude usage in your product, leaves those requests running in your organization, under your data retention and encryption keys. For that reason, don't offer it to any customer that needs HIPAA, FERPA, or customer-managed encryption key coverage for this usage.